**What Claude reads after a Wolfram Alpha lookup**

Labeled plain text is what Claude receives back when it asks for a Wolfram Alpha computation in the April 3, 2024 Claude Cookbook recipe for the Python `anthropic` SDK. Headings such as "Query:", "Input:" or "Input interpretation:", and "Result:" carry the core answer. Depending on the question, more material follows: unit conversions, URLs of images, Wolfram Language code like `NumberLinePlot[42]`, and a closing link to the Wolfram|Alpha website result. This text is the response body of the Wolfram Alpha LLM API, which the recipe's `wolfram_alpha_query` function returns on success:

```python
response = requests.get(url, timeout=30)
if response.status_code == 200:
    return response.text
```